**Checking scope before a bulk Sentry issue update**

Before changing many Sentry issues at once, run the search as a GET and confirm which issues it matches. The sentry-api skill in Anthropic's claude-tag-plugins repository gives this advice because a bulk PUT selected by `query=` affects every matching issue; the other way to select is by listing issues with `id=`, as below. Deletion calls for care as well, since an issue `DELETE` is async and irreversible.

```
PUT /api/0/organizations/{org}/issues/?id=1&id=2
```